**Questions and Answers: Code w/ Claude 2026 San Francisco and Its Diamond-Mining Agent Contest**

*What is Code w/ Claude, and can the San Francisco event be watched afterward?*
It is the developer conference run by Anthropic. Material recorded at the 2026 San Francisco event is available to replay, and Anthropic says that it covers keynotes, demos and conversations with the teams behind Claude.

*Did the program include a competitive session?*
Yes. "Agent Battle: Mine the most diamonds in 45 minutes" was listed with the session type Workshop. Anthropic billed it as a build-off in which participants would go head to head, with the aim of building the top-performing agent in the room.

*What were participants in Agent Battle expected to do?*
Three activities were named: build an agent, submit runs, and watch the results. The agents were to compete on a shared game harness, a game setup common to everyone taking part.

*How were attendees meant to follow the standings?*
A leaderboard on the big screen was to carry both the scores and a live game feed, streamed to it during the session.

*Who was the speaker, and when was it scheduled?*
The speaker named for Agent Battle was Anthropic's Matt Roknich. The session was on the schedule for the afternoon of May 7, 2026, starting at 3:00 PM and ending at 3:45 PM, in San Francisco, USA.